A teaching assistant preparing a workshop wants to show students what happens between loading a Claude Code plugin and being able to call the external tools it brings along.

The `mcp-integration` skill, part of the plugin-dev plugin in anthropics/claude-plugins-official, lays out this lifecycle for a plugin's MCP (Model Context Protocol) server in five steps:

1. The plugin loads.
2. The MCP configuration is parsed.
3. The server process is started, for a local stdio server, or the connection is established, for an SSE, HTTP or WebSocket server.
4. Tools are discovered and registered.
5. The tools become available under names of the form `mcp__plugin_...__...`.

Step three is the only one that differs by server type. A stdio server runs as a local child process, while the other three types are reached through a URL.